An algebraist's run proved a theorem, aimed higher, and fell short. He fears the write-up will present a real result as a failure.

The FINALIZE BRIEF of `/math-proof:siege` (math-proof Claude Code plugin) addresses this. It applies when the newest `[GOAL]` line in the claims ledger is not PROVED, or is PROVED but not certified by two `[AUDIT]` lines and its proof does not survive the verify report and the judge's repairs. If the ledger then holds, in force, a PROVED `[GOAL]` line for a different claim, that proved goal (the most recent if several) becomes the theorem of `proof.md`, not a lesser result. The raised goal is reported after it as attempted, not as a gap in the main claim. The Status section says which claim is the main one and that the raised goal was not reached.